**The `limit` parameter of List Skills**

`limit` is an optional numeric query parameter of the Claude API's beta List Skills endpoint (`GET /v1/skills`). It sets how many results are returned per page. The minimum is `1`, the maximum is `1000`, and the default is `20` when the parameter is omitted. The following call asks for pages of 100 skills:

```bash
curl "https://api.anthropic.com/v1/skills?limit=100" \
    -H 'anthropic-version: 2026-10-21' \
    -H "Authorization: Bearer $ANTHROPIC_API_KEY"
```